**Our team argues things out in long chat threads and then nobody remembers the outcome. Does Anthropic have a ready-made recipe for fixing that with Claude?**

Yes. Claude Academy has a use case called "Thread to decision doc," which runs in Claude Cowork and is listed as taking about 10 minutes. It takes a long chat thread or an email chain and turns it into an entry in a decision log. Each entry records three things: what was decided, who owns each next step, and what is still open. You connect your tools or give Claude a folder of exported conversations, paste in a short prompt, and Claude appends the record to your running log.